A named owner, a budget line, and a metric to track: Anthropic recommends giving all three to each of seven long-running security projects. Those projects cover observability, an estate map, resilience, patching, security review, incident response, and post-quantum cryptography (PQC). Because every one will take time, teams should begin right away. Michael Moore made this argument in the December 18, 2026 article "Seven security projects for defenders to start now."